**Q: I assumed the Anthropic SDK for Python copied in the whole httpx-aiohttp package, with both of its variants. Is that so?**

No, it takes only one of them. The SDK vendors (copies into its own tree) the `httpx2` variant of httpx-aiohttp, which amounts to three files from the published source distribution (sdist) `httpx_aiohttp-0.2.0.tar.gz`:

```
src/httpx_aiohttp/httpx2/__init__.py
src/httpx_aiohttp/httpx2/client.py
src/httpx_aiohttp/httpx2/transport.py
```

The upstream package also has an httpx-1.x variant, and that one is not vendored. In the anthropics/anthropic-sdk-python repository, the copied `httpx2` code lives under `src/anthropic/_vendor/httpx_aiohttp/`, where it supplies the aiohttp-backed transport for the SDK's `DefaultAioHttpClient`.